Priyanka shares her animated background with her team, and a colleague who keeps reduced motion turned on reports seeing only a rough placeholder image. In a Claude Code mod (a plugin) for the Desktop app's Code tab, the `Shader` element wraps an `Svg`, and the app draws the GPU animation over it. Users see the `Svg` alone when the shader can't run, and reduced motion keeps any shader from running. The `Svg` should therefore be drawn as a finished picture. Even a solid fill in her JavaScript works as a complete backdrop:

```javascript
const STILL =
  '<svg xmlns="http://www.w3.org/2000/svg"' +
  ' viewBox="0 0 1 1" preserveAspectRatio="none">' +
  '<rect width="1" height="1" fill="#1a3a9c"/>' +
  '</svg>'
```

She passes it as `Svg({ source: STILL, alt: 'A dark blue background' })`. `Shader` requires Claude Code v2.1.326 or later in the Code tab.